**My parser started seeing `"diagnostics": null` in Claude API Messages responses. I never asked for that field. Is something misconfigured?**

Nothing is wrong. That field belongs to cache diagnostics, and since September 23, 2026, every response from `POST /v1/messages` on the Claude API includes it. A `null` value means that your request did not include the `diagnostics` object, which is how a request opts in to the feature.

The change arrived in two steps. From September 18, 2026, requests sending the `cache-diagnosis-2026-04-07` beta header always got the field, with `null` replacing the earlier behavior of omitting it when the request had no `diagnostics` object. On September 23 the same rule extended to all Messages responses. If your code tests whether the key exists to detect diagnostics, test for a non-null value instead.